**Q: I heard Claude Code merged slash commands and skills at some point. That must have changed how my existing commands behave, right?**

No. Claude Code 2.1.3 did merge slash commands and skills, but its changelog says the merge came "with no change in behavior." The stated purpose was to simplify the mental model, so that users think about one concept where there had been two. A separate addition in the same 2.1.3 release was a release channel toggle in the `/config` command, which lets you choose between the `stable` channel and the `latest` channel.